**Poptin's Marketing Brain plugin goes past SEO into things like onboarding and sales proposals, right?**

That's correct. Poptin's listing for Marketing Brain - SaaS, eCommerce & Sales, a plugin in the Claude marketplace, names twelve topics to explore. SEO (search engine optimization) comes first, followed by content strategy, social media, growth hacks, positioning, lead generation and email automation. The list continues with ecommerce CRO (conversion rate optimization), SaaS onboarding, retention, live chat and sales proposals. Both of the subjects you mentioned are on it, with onboarding listed specifically as SaaS onboarding, meaning onboarding for software-as-a-service products.